# Fact sheet: availability and data handling for scheduled deployments

**What the feature is.** Scheduled deployments let an agent start sessions by itself on a recurring schedule. They are part of Claude Managed Agents and are managed through the Deployments API.

**Release status.** The feature is in beta on every model. Requests need the beta header `managed-agents-2026-04-01`.

**Platforms.** All three carry beta status:

* Claude API
* Claude Platform on AWS
* Claude Models on Google Cloud (Anthropic managed)

**Zero data retention (ZDR).** Claude Managed Agents is not eligible. Sessions are stateful resources, and a session's transcript persists until you delete it. One exception exists: self-hosted Managed Agents under Legacy ZDR.

**HIPAA.** Not eligible. The exclusion covers every Managed Agents sub-feature, scheduled deployments included.

**Endpoints that these data-handling terms apply to.** `/v1/agents`, `/v1/sessions` and `/v1/environments`.

**Evaluating the feature.** You don't have to wait for the first cron occurrence to see a deployment work. The `run` endpoint executes it outside its schedule, as in this Python SDK call:

```python
run = client.beta.deployments.run(deployment.id)
```

The call creates a session immediately. It also writes a deployment run, the record kept for each attempt, marked with `trigger_context.type: "manual"`, whereas scheduled attempts carry the type `"schedule"`. This is the way to test a deployment before committing to its schedule. Because the test creates a session, it leaves a transcript that stays until deleted, as with any other session.